**Never retried, or no model to retry on?**

A Claude API request comes back refused, and its category turns out to be the reason no second model answered. That can mean the category is on the excluded list, which is never retried on the server. It can also mean that default routing was in use and has no recommended model for that category, a gap tied to the `"default"` setting. Both limits belong to server-side fallback, and logging `stop_details.category` shows which category a given refusal carried.